`additionalModelRequestFields` is where the `Converse` API on Amazon Bedrock expects `user_profile_id` in an Enterprise Frontier Safeguards (EFS) request. That ID, which starts with `uprof_`, names the user profile identifying a platform's end customer to Anthropic. `Converse` is the exception among the three APIs: Messages and `InvokeModel` both take `user_profile_id` in the request body. The streaming version of each API uses the same location as its non-streaming form. An EFS request with a missing profile fails with a 400 error.